**My understanding is that pinning `system` and `tools` per conversation means safety updates only apply to new sessions. Is that the price of keeping Claude's thinking valid?**

That understanding is mistaken. Pinning covers ordinary releases, because preserved thinking on the Claude API invalidates `thinking` blocks when the conversation before them changes. A tool removed or an instruction changed for safety has to reach conversations already running as well as new ones.

The delivery method is to append. To withdraw a tool, add a `tool_removal` block to the running conversation. To change an instruction, add a mid-conversation system message. The earlier `system` and `tools` stay as last sent. A secret, injected text or personal data that must be deleted is handled differently: it is removed from `system` and `tools`, and all of the conversation's thinking blocks are deleted.